The protocol identifier block on the title page from Step 2 of Anthropic's clinical-trial-protocol Claude Code skill (anthropics/healthcare) has three items. The first is the protocol number or code, which follows the sponsor's format if the sponsor has one and otherwise uses this pattern:

```
PROTO-[InterventionAcronym]-[Indication]-001
```

The second is the product or device name. The third is a protocol/amendment number, for example "Protocol No.: 001-00" for the initial version.